A computer science student adapting a Slack summary agent for his lab sees the planning step list fewer items than expected, and later a complaint about an unrecognized file. The Daily brief quickstart (anthropics/claude-quickstarts, on Claude Managed Agents) explains both `ant apply` symptoms.

When `ant apply` plans 3 resources instead of 5, the memory stores are written the wrong way in `deployment.md`. They must be entries of this form:

```yaml
- path: ./memory_store_x.yaml
```

Writing them as `memory_store_id: ./...` is the mistake to correct.

When `ant apply` says that it cannot tell what kind of resource `vault.yaml` is, there are two possible causes. Either the file lost its `type: vault` line, which he should put back, or his `ant` CLI is older than 2.0, the minimum version that the project needs.